**Watching or logging a research agent's activity (Claude Agent SDK, Python)**

A running agent's activity can be shown live or handed to other code. For live display, such as seeing tool calls and thinking while they happen, the Claude Cookbook's `research_agent/agent.py` module uses `print_activity()`, a function it imports from shared utilities. When the activity should feed a custom handler, with logging and monitoring as examples, the text has to be extracted, and the module's function for that is `get_activity_text()`. Both are core functions of this Python module, which wraps a research agent built on the Claude Agent SDK.